A logistics company runs its shipment-tracking backend on Azure, and one of its developers wants to add a Claude-powered assistant that reads very long customs files. Her team prefers to sign in to every service the Azure way, so she has been putting off the project.

Claude in Microsoft Foundry fits this setup. It provides Claude models through Azure-native endpoints and Azure-native authentication. She can call it in either of two ways: with one of Anthropic's client SDKs, which support Foundry through a platform-specific package or client class, or with direct HTTP requests. Features such as the 1M-token context window are also available on Foundry, which is relevant for her long files. To begin, she needs an active Azure subscription and access to the Foundry portal at https://ai.azure.com/.